**Which big accounting firms are actually using Claude, and for what?**

Armanino is one example. Anthropic's Claude Platform customer case study describes it as one of the largest accounting firms in the United States, and says it uses Claude on Amazon Bedrock across its audit, tax and consulting practices. The case study names three results of bringing AI into Armanino's workflows: significantly fewer manual tasks, better communication with clients, and faster innovation. It adds that these improvements have let the firm deliver faster and spend more time on high-value items that benefit its clients.